Totals in an online-course company's monthly Claude budget email drift by tiny fractions, because the Python script converts every money field with `float()`. An earlier version forgot to scale the numbers at all.

The figures come from the Spend Limits API for Claude Enterprise organizations, where every monetary value is a string in minor units of the organization's billing currency. For USD the minor unit is the cent, so `"50000"` represents $500.00 USD. The values should be parsed as decimals and divided by 100 to display dollars, and binary floating-point should be avoided for large values.

```python
from decimal import Decimal

amount = "50000"                  # cents, for a USD organization
dollars = Decimal(amount) / 100
print(f"${dollars:.2f}")          # $500.00
```

The script can do its sums on the decimal values and format them only at the end.